An agent that checks competitors' prices is being set up on an office computer that also has a mail program and can save files. Kwame, the analyst who requested it, asks whether any of those extras should be removed.

They should. Anthropic's May 2026 article "Best practices for computer and browser use with Claude" recommends scoping a computer use agent's permissions, which means limiting what it can do to what the workflow needs. If the workflow doesn't require file downloads, the agent should not have access to download files. If it doesn't need to send emails, it should not have access to an email client.

The reasoning concerns prompt injection, where adversarial content tries to hijack the agent. Anthropic says reducing the blast radius of a successful injection is as important as preventing the injection itself. Kwame's price checker needs neither mail nor downloads, so both are withheld.